A teammate messages Tomás: "What's happening with pull request 1234?" He has many Claude Code sessions running and has been keeping a text file that maps pull requests to session names.

He can drop the file, because agent view looks this up itself. Agent view is the research-preview screen for background sessions, opened with `claude agents`. In the dispatch input at the bottom, he types the number or pastes the pull request's URL:

```
#1234
```

The list filters to the session working on that pull request, and merge requests work the same way. If a session is already working on it, Claude Code selects that row instead of dispatching a new session.

Other links also act as filters, with a different match: any other URL shows the session whose first prompt contained that URL.